**How do I see what Claude searched for during a conversation? Swift, Foundation Models.**

Read `session.transcript.claudeServerToolActivities`. In the Claude for Foundation Models Swift package (beta), that property lists every server tool call in the conversation. Server tools are web search, web fetch and code execution, which run on Anthropic's infrastructure.

Each item is a `ClaudeServerToolActivity`, and its `content` describes the call. For a web search, that includes the `query` and, once they arrive, the search results.

```swift
for activity in session.transcript.claudeServerToolActivities {
  if case .webSearch(let search) = activity.content {
    print("Searched for \(search.query)")
  }
}
```